**Worked example: a feature and a bug fix at the same time in Claude Code**

A developer wants Claude Code to build an authentication feature while a second session fixes an unrelated bug. She uses git worktrees: each is a working directory with its own files and branch, yet all of them share history and the remote with her main checkout. Giving each session one means two separate copies of the files, so the edits stay apart.

In the first terminal, inside a repository she has already trusted, she runs:

```bash
claude --worktree feature-auth
```

In a second terminal she leaves the name out:

```bash
claude --worktree
```

Claude generates a name for this one, along the lines of `bright-running-fox`. A different name of her own choosing would have worked as well.

Three follow-ups come up.

The main checkout now lists worktree contents as untracked files. Adding `.claude/worktrees/` to `.gitignore` stops that.

Neither worktree is ready to run the project, because each is a fresh checkout. She asks Claude to install dependencies in one and runs the project's setup by hand in the other's directory under `.claude/worktrees/`. Her `.env` file is gitignored, so she adds a `.worktreeinclude` file to have it carried into every new worktree automatically.

Later, in a session started from the main checkout, Claude enters a worktree. Her hook command, `${CLAUDE_PROJECT_DIR}/.claude/hooks/check-style.sh`, still runs the script from the directory where that session began, since the variable doesn't move. To learn the worktree path, the script reads `cwd` from the hook's input JSON, which holds the worktree root and shifts whenever Claude runs `cd`.